`mail` settings have to be present on a self-hosted Claude Managed Agents server at the time a daily check finds a session, or risk detection never emails about that session. Configuring `mail` later doesn't bring those emails. Dismissed sessions follow a different rule: after you dismiss a session, risk detection emails about it only if a later review flags it again.